**`UserPromptSubmit` block at pickup drops the message**

A `UserPromptSubmit` hook can block a message at pickup, the moment Claude Code takes up a message you sent while a turn was already running. In the TypeScript Agent SDK, when the hook's output is a block alone, Claude Code drops that message. It never reaches Claude, it isn't kept for a later turn, and you get no result for it. Its `uuid` shows up in no result's `user_message_uuids` list. If your hooks can block messages, set a timeout on waiting for a result that lists a message sent mid-turn.